The `dpa-review` skill in Anthropic's claude-for-legal repository includes a pointer, at its gate for signing a Data Processing Agreement, for non-lawyers who need a licensed attorney, solicitor, barrister or other authorised legal professional. It says the professional regulator's referral service is the fastest starting point. The bodies it names are the state bar in the US, the SRA or Bar Standards Board in England & Wales, and the Law Society in Scotland, Northern Ireland, Ireland, Canada and Australia. Elsewhere, it points to the jurisdiction's equivalent.